**Q: Streaming only covers the prose Claude writes, doesn't it? I'd expect nothing else worth handling in the tool runner's events for Go or Ruby.**

There's a second kind of content. Events from the streaming tool runner (beta) in the Claude SDKs carry text and also partial input JSON, which arrives in fragments. The names differ by language:

| SDK | Text | Partial input JSON |
| --- | --- | --- |
| Go | `anthropic.BetaTextDelta`, `.Text` | `anthropic.BetaInputJSONDelta`, `.PartialJSON` |
| Ruby | `Anthropic::Streaming::TextEvent`, `event.text` | `Anthropic::Streaming::InputJsonEvent`, `event.partial_json` |

In Go, these are delta types found by switching on the `Delta` of an `anthropic.BetaRawContentBlockDeltaEvent`. In Ruby, you match the event class directly:

```ruby
runner.each_streaming do |stream|
  stream.each do |event|
    case event
    when Anthropic::Streaming::TextEvent
      print event.text
    when Anthropic::Streaming::InputJsonEvent
      print event.partial_json
    end
  end
  puts
end
```